A hotel booking backend lets its agent check room availability several times in one conversation. The developer has tried labeling each answer with the function's name, then with a job number from the hotel's own queue, unsure how a reply is tied to its request.

Claude Managed Agents links them by event ID. When the agent calls a custom tool, meaning a function the application runs, the session emits an `agent.custom_tool_use` event with an `id` such as `sevt_abc123`. That `id` is the value for `customToolUseId` on the result. In the Anthropic Java SDK's beta sessions API:

```java
BetaManagedAgentsUserCustomToolResultEventParams.builder()
    .customToolUseId("sevt_abc123") // the agent.custom_tool_use event's id
    .addTextContent("Three rooms are free.")
    .build()
```

Keep the event's ID alongside the pending lookup, then add the built result to `EventSendParams` with `addEvent` and pass that to `client.beta().sessions().events().send`.